When images or documents are what tip a request over the Claude API's 32MB limit, Claude Code retries with them stripped. This applies when the request went directly to the API and the API rejected it, not when it passed through a proxy, gateway, or cloud provider. The message for this case breaks down the size, for example `Request too large (max 32MB; 20.1MB of about 33.4MB is images or documents).`